**Q: I'm an artist more than a coder, and I'd love to make my own character for the Claude desk pet. Is there anything in the claude-desktop-buddy repo besides firmware source?**

Yes, Anthropic's claude-desktop-buddy repository has two folders beside `src/`. The `characters/` folder contains example GIF character packs, and the `tools/` folder contains generators and converters. A character pack is a folder with a `manifest.json` file and 96px-wide GIFs, and `characters/bufo/` is a working example.

Within `tools/`, `prep_character.py` takes source GIFs of any size and produces a 96px-wide set with the character at the same scale in every state. Running `tools/flash_character.py characters/bufo` stages that pack into `data/` and runs `pio run -t uploadfs` over USB, which skips the Bluetooth transfer.